No onboarding budget, no institutional memory beyond what gets written down, and no guarantee that any contributor will still be around next year: these three conditions of open source work are why a maintained AI context layer, meaning written project knowledge kept for Claude to use, matters especially for such projects. The argument appears in Anthropic's article on Brendan MacLean and Skyline, the open source protein analysis software of the University of Washington's MacCoss Lab.